`asc` and `desc` are the two values of the Claude API's `order` query parameter, which chooses the sort direction on list endpoints that support sorting. The choice carries through a whole paging run. A `page` cursor, the opaque value taken from an earlier response, is valid only with the `order` under which it was created. A client that fetched its first page with `order=desc` should keep sending `order=desc` alongside each cursor that it passes in `page`.